**`display_color` in Create Workspace**

`display_color` is an optional body parameter of the Claude API's beta Create Workspace endpoint (`POST /v1/organizations/workspaces`). Its value is a hex color code that represents the Workspace in the Anthropic Console. The string has a maximum length of 7 characters and must match the pattern `^#[0-9A-Fa-f]{6}$`, meaning a `#` followed by exactly six hex digits in upper or lower case.

```json
{
  "name": "Marketing",
  "display_color": "#FF8800"
}
```